Process owners at Sanjay's company drop walkthrough notes into a Controls folder whenever they finish one, and he checks it by hand to see what needs documenting. He has already saved `/controls-package`, a custom Claude Cowork skill that carries his standards for the narrative, risk and control matrix (RCM) and flowchart.

A scheduled task can run that skill on each new walkthrough. Sanjay gives Claude access to the parent Controls folder and asks:

```
Set up a scheduled task for weekdays at 9am: check Controls for any new walkthrough file, run /controls-package against it, and write the narrative, RCM, and flowchart to a subfolder named for the process. Skip any walkthrough older than its package, and never overwrite an existing file.
```

When the folder is on his computer, the computer must stay on and awake with the Claude desktop app open.